**Is the Git copy on these laptops new enough?**

Marcus inherited laptops whose Git for Windows was installed years ago. Before he tells Claude Desktop to use that `ssh.exe` for SSH remote sessions, he wants to know whether it qualifies.

A non-Microsoft OpenSSH client named in `sshClientPath`, including a per-user one under `AppData\Local`, makes the connection only if it is OpenSSH 8.5 or later and accepts the options that Claude Desktop passes. A current Git for Windows does. To see the version, Marcus runs the client with `-V` in a Command Prompt window:

```
"C:\Program Files\Git\usr\bin\ssh.exe" -V
```

If the version is below 8.5, he updates Git first. With `sshTransport` set to `system-openssh`, a client that misses this condition makes connections fail with the card "Ask your IT team to fix the configured SSH program".